**Runner egress rule and trust stores with the self-hosted Agent Proxy**

The runner egress rule sets what Claude Code sessions on a self-hosted runner can reach, and with the self-hosted Agent Proxy (public beta) you limit it to the proxy. The rule then blocks programs that connect without the proxy, such as database clients and tools that ignore the session's proxy settings. Certificate checks need attention too. The proxy decrypts HTTPS, so a tool that keeps a trust store of its own needs the proxy's certificate authorities (CAs) added to it.